Suppose an MCP (Model Context Protocol) server is running a long export for Claude Code and you no longer want it. First check that the server is connected, because a cancel request can't go out otherwise; `/mcp` lets you reconnect it. Then either tell Claude to stop the job, or highlight it in `/tasks` and hit `x`. Two things follow: Claude Code gives up tracking this MCP task for good, and it asks the server to cancel. The server might complete the work anyway.